Marisol teaches middle-school art and has an idea for a small game in which a fox collects falling leaves. She wants something her friends can actually play, but one of them only uses a Windows laptop, another lives on an Android phone, and a third will only click a link.

Godot Game Design, a plugin listed in the Claude marketplace, addresses this kind of goal. Its listing says: "Describe a game and get it finished in Godot: a Windows program, an Android app or a web page you can send to friends." Those three forms match Marisol's three friends. According to the listing, her part is to describe the game, and the result is a finished game made in Godot. She can get the plugin through the "Add to Claude" button on its marketplace page.